Ahead of a release, the platform engineer at a weather-forecasting startup wants Claude in Slack to edit the forecasting service's code but only look at the shared data schemas. Her admin tool is written in Java, and she is searching for a per-repository permission flag.

A Claude Tag Bundle, the setup that is attached to Slack channels or workspaces, expresses this with two separate lists. Repositories that get write access go in `repositories`, and repositories that get read-only access go in the read-only list, spelled `readOnlyRepositories` in Java and PHP. The base name of that list is `read_only_repositories`, while C# and Go use `Repositories` and `ReadOnlyRepositories`.

```json
{
  "repositories": ["stormcast/forecast-service"],
  "read_only_repositories": ["stormcast/data-schemas"]
}
```

The Claude Tag API is in beta and is available to Claude Enterprise organizations only.